Usage credits let Claude Pro subscribers continue working with Claude beyond the usage limits included in the plan, and a subscriber has to enable them. They are one of two ways to get more than Pro includes. The other is changing plans: Max and Ultra both offer more usage for individuals than Pro does.